**The session budget covers workflow runs**

The session budget in Claude Managed Agents (beta) also applies to dynamic workflow runs, which the session's agent starts to spread work with many pieces across threads. Every model request a run makes counts toward the session's usage and its budget. Once the budget is reached, all open runs pause and remain open. Each run that was not already idle sends a `workflow_run.status_idle` event at that point.